An IT manager at a holding company is asked to link a subsidiary's Slack workspace to Claude. He is an Owner of the parent company's Claude organization, so he expects to do it himself, yet the link is supposed to live in the subsidiary's organization, where he is an ordinary member.

For Claude Tag (Claude working in Slack channels, on Team and Enterprise plans), this link is called the pairing, and pairing is Owner-only. The person who does it must be an Owner or Primary Owner of the very Claude organization that will hold the pairing. Owner status in another Claude organization does not apply. The manager therefore has to bring in an Owner or the Primary Owner of the subsidiary's organization to complete the pairing.